# Reading an agent definition line by line: self-hosted Claude Managed Agents

An agent on a self-hosted Claude Managed Agents server can be described in one Markdown file. This one, `quickstart-agent.md`, is used with the Docker Compose stack, which is meant for development and not for production:

```markdown
---
name: Quickstart agent
model: claude-opus-5-6
tools:
  - type: agent_toolset_20260401
---

You are a helpful assistant.
```

The block between the `---` lines is the frontmatter. It names the agent `Quickstart agent`, selects the model `claude-opus-5-6` and lists a single tool type. The body below it is one sentence, `You are a helpful assistant.`

The `tools:` entry deserves the closest look. With `agent_toolset_20260401` listed this way, the file equips the agent with the built-in tools, and the agent may run them without asking for your approval first. Those tools run in containers on the Docker host, so choose a machine with nothing on it that needs protecting.

With the `ant` CLI pointed at your server, one command turns the file into an agent:

```bash
ant apply --yes quickstart-agent.md
```

Before it succeeds, the command warns that it `could not determine the organization and workspace` and shows a `404` error. A server that you host yourself is expected to produce this warning, and the agent is created right after it.

Since the tools run unprompted, it is worth proving where they run. In a session with this `claude-opus-5-6` agent, send:

```text
Run `hostname` with the bash tool and tell me the output.
```

The reply is a hostname beginning with `cma-sandbox-`. That is the name of the session's sandbox container, so the command executed there and not on your own machine.